**Covered Models on Amazon Bedrock**

Covered Models are Claude models, including Claude Opus 5.6, that require 30-day data retention unless you qualify to use them with zero data retention. Before you call one on Amazon Bedrock, make sure that you meet its data retention requirement. For Claude Opus 5.6, unless Anthropic or AWS has confirmed your account for zero data retention, the model runs only in a data retention mode that retains prompts and responses, such as `aws_review`.